For a museum's collections team, Ingrid is designing a timeline of how an agent's notes have changed. She wants a different icon for each sort of change, and she has to know how many icons to draw and which values to match them to.

The notes are memories in a memory store on Anthropic's beta API, and every change to a memory adds one memory version. The kind of change that a version records is given by the type `BetaManagedAgentsMemoryVersionOperation`:

```
BetaManagedAgentsMemoryVersionOperation = "created" or "modified" or "deleted"
```

Three icons cover it: one for `"created"`, one for `"modified"` and one for `"deleted"`. The values are lowercase strings, and Ingrid matches them exactly as written. She needs no icon for an update that left a note the same, since such an update gives the memory no new version.